**Requesting a daily gap-fill rule**

A daily interval is written directly into the request when a user wants Claude to set up an automatic gap-fill rule. The single line identifies the wallet by name and short address, then the asset symbol and the platform:

```
Please create an auto gap-fill rule for wallet "<name>" (<short-address>), asset <symbol> on <platform>, with a daily interval.
```

Everything Claude needs is in that sentence. In the TRES Finance plugin for Claude Code, the tres-recon-gaps dashboard calls this format the Auto-fill prompt.